Switching Claude Code managed settings between organization-wide and by-group application, reordering groups, creating, replacing or deleting a group's settings, and setting, replacing or clearing the defaults all need `write:claude_code_managed_settings` on an Enterprise Admin API key. Inspecting that configuration, including the defaults that apply to everyone else, needs `read:claude_code_managed_settings`. Neither scope reaches beyond the organization the key was created in, and the Claude Code Managed Settings API is in beta.